# How to set up the floor view from a plant drawing

The floor view in the daily-production-report skill of Anthropic's Claude for Manufacturing plugin is a schematic of the plant floor with each machine's figures on it. Setup is attended and takes two turns: the first shows the proposed layout and asks, and the second saves it.

1. **Attach a PDF or an image.** A DWG or other CAD file cannot be used, and the skill tells Claude to request a PDF or image export in its place.
2. **Send one floor.** A layout holds a single floor. A multi-floor drawing is handled one floor at a time, and support covers only the main floor.
3. **Be ready to supply a clearer plan.** Claude sets a `read_confidence` value of `clean`, `partial` or `poor`. On `poor`, meaning the plan cannot be read reliably, the instruction is to stop the setup turn and ask for a clearer plan.
4. **Check the machine count.** It is stated before anything else, so that a machine missed on a busy drawing gets noticed.
5. **Review the tables.** A busy drawing gets one table per area. Past about 12 machines, approval is taken one zone at a time. How much each drawn machine later shows follows the skill's Dense floors rules, which depend on the number of confirmed machines drawn.
6. **Settle ambiguous labels.** Where a label could match two assets (machines as the plant's data names them), Claude is to propose neither and ask which is meant. A guessed match or a misread small label could put one machine's OEE (overall equipment effectiveness) on another.
7. **Note where the layout was saved.** If the plant setup page cannot be saved, the layout stays in the current task's `profile_path`, the location of the plant profile, and Claude is told to say that it lasts only for that task.